**`gen_ai.tool.call.arguments` and `anthropic.tool_result.content`**

`gen_ai.tool.call.arguments` holds the arguments of a tool use, and `anthropic.tool_result.content` holds its result. Both are OpenTelemetry attributes on the tool span in a Claude Managed Agents session trace, the span that records a tool use. They are available with Full content, the content mode that adds model prompts and responses to spans. Metadata only is the default mode, so Full content has to be chosen to read them.